**Extra sentences in the "bound to a different conversation" 400**

The Claude API's thinking-signature 400, returned on models such as Claude Fable 5.2 when history changed after a thinking block was produced, has this core text:

```
messages.N.content.M: Invalid `signature` in `thinking` block. The block is bound to a different conversation. Remove the block, or set `thinking.block_binding.prefix_mismatch_behavior` to "drop_block".
```

Up to two sentences can be added. One names the beta header and appears when the request didn't send that header; the `block_binding` field belongs to beta `thinking-binding-controls-2026-08-01`. The other is optional and names the first message that changed.